**Q: Writing an ops runbook. What events should send us back to a Claude API user profile that already exists?**

Plan for two. The first is a change in the end customer's details, where an end customer is a customer who uses Claude through your product or platform and is represented by that profile. The second is Anthropic restricting or banning one of your user profiles. That second event follows from what user profiles do: because Anthropic can tell each end customer's traffic apart, a restriction or a ban can apply to one profile instead of your whole organization. Anthropic's "Manage user profiles" guidance covers both situations.